Working across apps, the Claude for Microsoft 365 feature that lets Claude read from one of Excel, PowerPoint, Word, or Outlook and make changes in another, depends on how the user signs in. It is available when the user signs in with a Claude account directly. Connections through Amazon Bedrock, Google Cloud Vertex AI, Microsoft Foundry, or an LLM gateway do not support it.